**Two kinds of plugin pin in Claude Code**

Plugin marketplaces in Claude Code can pin a plugin in two distinct ways. The community catalog's commit SHA pin chooses which git commit gets checked out. Independently of that, a marketplace entry with an `archive` source can specify a `sha256` digest for the file to download. Should the downloaded file not match that digest, the install is refused, and the error reads "Plugin archive integrity check failed".